A hospitality group connects its HR system to Claude Enterprise so that new hires get invited automatically. The integration's key holds `write:members`, which creates and withdraws invites and changes member roles. The next requirement is that each invite should place the hire in a department group and give them the `managed` role, and the key can't do either.

Those two actions need a pair of scopes on the Enterprise Admin API key. Assigning the `managed` role, whether on a role change for an existing member or on an invite, requires both `write:members` and `write:rbac_groups`. Assigning groups on an invite requires the same pair. `write:rbac_groups` is the scope that creates, renames, and deletes groups and adds or removes group members. The developer asks the primary owner for a key with both selected.